**Q: How do I get rid of one chat in Claude?**

Deleting a single conversation in the Claude app takes three steps:

1. Navigate to the conversation you want to remove so that it is open on screen.
2. Click the conversation's name, which is shown at the top of the screen.
3. Select "Delete" from the options that appear.

Those same options also include "Rename", so make sure you pick "Delete" if removal is what you want. This route acts on the one conversation you have open. If you later need to clear several chats in one go, the Claude app offers bulk deletion from the Recents list.